"Did our Singapore bucket fail, or did nobody ever set one?" asks Wei Ling, who has just inherited a game studio's setup of Claude on Google Cloud's Agent Platform. The colleague who built it has left no notes.

She can settle it with the Claude API's Get Google-Managed Project Data Controls endpoint, `GET /v1/organizations/providers/google/projects/{project_number}/data_controls`. It is in beta, so requests send `google-managed-data-controls-2026-09-01` in the `anthropic-beta` header, and her organization must have proved that it owns the project.

In the response, an enabled `storage` control has a `status` map keyed by region code. The code `sg` stands for the `asia-southeast1` regional endpoint. If the `sg` entry has `type` `not_configured`, no Cloud Storage bucket is set for that region. That differs from `failed`, where a bucket was configured but the region stopped retrying verification before it passed.